**Q: I'm evaluating the Superhuman Mail plugin for Claude and want to know how it looks things up. Which tools are for searching and reading mail?**

Among the 24 tools named on the Superhuman Mail listing in the Claude marketplace, these seven relate to reading and searching mail:

- `query_email_and_calendar`
- `list_threads`
- `get_thread`
- `get_message`
- `get_attachment`
- `get_labels`
- `list_splits`

As its name shows, `query_email_and_calendar` spans both email and calendar, which matches the listing's statement that you can search your inboxes and calendars from Claude. The names `list_threads`, `get_thread`, `get_message` and `get_attachment` refer to threads, individual messages and attachments. Only the tool names appear on the listing, with no parameters.